Direct sharing is one of three ways to distribute a Claude Code plugin, and it suits a small audience. You give the recipients either the plugin's directory or a `.zip` archive of that directory. Nothing has to be published: no marketplace listing and no submission to Anthropic's directory. Both forms are accepted by the `--plugin-dir` flag, which loads a plugin for one session without installing it:

```bash
claude --plugin-dir ./my-first-plugin
```